**Why shell commands can read outside the working directories on an SSH host**

A shell command in a Claude Desktop SSH remote session can read files beyond the working directories in two cases: the host runs Windows, or it lacks Claude Code's sandbox dependencies. Approval is required for only some commands there. Claude's file tools remain confined in both cases, so the gap affects the shell alone. The managed setting involved is `blockReadsOutsideWorkingDirectories`, which relies on those dependencies to keep files hidden from the shell.